Teams across an e-commerce company have hooked Claude up to outside tools, and the security engineer's inventory is a wiki page that people forget to update. He also has the company's own usage rules to check against. Lasso Security integrates with the Claude Compliance API to give security teams centralized visibility into who is using Claude, what they are doing, and which MCP servers (tool connections built on the Model Context Protocol) and skills they invoke. Lasso classifies each interaction against customer-defined policies and keeps a full audit trail for compliance.

Because the company uses Claude Enterprise, its Primary Owner has to enable the Compliance API under Organization settings > API; Owners don't see that toggle. Once an access key exists, he connects by following the Lasso Security setup guide.